A model-versus-model gap from a `/claude-api hillclimb` eval is quoted only after failures have been classified per model. The reason is confounding: a failure mode that just one model triggers, such as a tool-calling convention the harness (the code that runs the eval) rejects from that model, is a harness bug and not a capability difference. The report gives the gap twice, once including those attempts and once excluding them.